**Q: Zoom Meeting SDK for Windows: which JoinParam fields take the ZAK and On Behalf tokens?**

The ZAK token, short for Zoom Access Key, goes in `userZAK`. The On Behalf Token goes in `onBehalfToken` and is meant for specific use cases. Both field names come from the zoom-meeting-sdk-windows skill, part of the partner-built Zoom plugin in anthropics/knowledge-work-plugins. They are two of the three options that the skill lists for apps joining meetings outside their own account, which must be authorized beginning March 2, 2026. The third option is the App Privilege Token (OBF), passed as `app_privilege_token` in JoinParam and recommended for bots.